Knowing what the reviewing Institutional Review Board (IRB) requires, and adhering to it, falls to the site investigator. Deviations from the protocol have to be sent to that board in line with its own policies, while finer detail on how deviations are handled goes in the study's Manual of Procedures (MOP). These statements end the customizable example text for heading 10.1.10 in `FDA-Clinical-Protocol-Template.md`, part of the clinical-trial-protocol skill in Anthropic's anthropics/healthcare repository.